A top pick recognition from TIME, given for overall quality and ease of use, is one of the outcomes that Anthropic's customer case study lists for a meeting-notes platform built with Claude. The same list reports that the platform's customers save hours every day and gain peace of mind, and that companies can replace separate, siloed tools with one shared source of truth. The platform described in these results is Circleback.